**Q: Wouldn't resolution-independent coordinates from Claude, say 0 to 1000 on each axis, save me all the resizing headaches?**

They would cost you accuracy, because Claude does poorly with normalized coordinates such as a 0 to 1000 scale. Write the prompt to request absolute pixel coordinates, for example "Give the bounding box of the chart in absolute pixel coordinates," and normalize in your application.

The pixels returned by the Claude API refer to the image Claude processed, so divide by that image's size after any resize and before padding:

```python
x_norm = x * 1000 / resized_width
y_norm = y * 1000 / resized_height
```

The resized size depends on the model. Claude 4.7 and later models allow 2576 px on the long edge and 4784 visual tokens, while all other models allow 1568 px and 1568 tokens.